**I already ran `ant auth login` on my laptop. Does the Anthropic Java SDK pick that up, or do I still have to export something?**

It can use that login. `AnthropicOkHttpClient.fromEnv()` resolves credentials from the environment, and three kinds are accepted: the `ANTHROPIC_API_KEY` variable, the `ANTHROPIC_AUTH_TOKEN` variable, or a profile created by `ant auth login`, a command of Anthropic's `ant` CLI. They are alternatives, so your profile counts as a credential.

```java
import com.anthropic.client.okhttp.AnthropicOkHttpClient;

var client = AnthropicOkHttpClient.fromEnv();
```

This is the default way to build the Java client for Claude Managed Agents work. It is preferred for local development, and it keeps you from hardcoding a key.